Claude in Chrome underwent special red-teaming, meaning deliberate adversarial testing, against attacks specific to browsers, Anthropic reported on August 25, 2025. These included hidden malicious form fields in a webpage's Document Object Model (DOM) that humans cannot see, and hard-to-catch injections through URL text and tab titles that only an agent might see. On a "challenge" set of four browser-specific attack types, Anthropic's new mitigations reduced the attack success rate from 35.7% to 0%.